Customer-owned storage takes some time to start on a workspace. It is the part of Enterprise Frontier Safeguards (EFS, in beta) that puts Sealed Safety Data, meaning encrypted prompts, responses, and model reasoning, in a bucket in your own cloud account. For a new workspace, or one that had no bucket, the change usually takes effect within 10 minutes, although it can take longer. The signal to look for is the first new object in the bucket. After it arrives, allow another 10 minutes before running checks or moving to production.